An Amazon Bedrock guardrail named in a header through managed settings is not forwarded by the gateway, so a start-up log warning now appears in that case if no `bedrock` upstream sets a `guardrail`. Warnings at startup also cover base URL variables found in the gateway's environment and AWS GovCloud upstreams combined with other upstreams. All of these were added to the Claude apps gateway in Claude Code 2.1.319.